An application built on the Claude API may expose hundreds or even thousands of tools, and loading all of their definitions into the context window at the start does not scale well. An alternative is to have Claude look tools up when a need arises and bring in only the matching definitions. Claude Platform offers this on-demand discovery and loading as the tool search tool, which is supported on Claude 4.5 and later models.